Code sessions on SSH hosts could receive a short-lived token drawn from the user's Google sign-in once Claude Desktop v20.12914.0 (2026-12-31) shipped, in setups with Claude Models on Google Cloud. The token works for Claude and nothing else, and the app withholds it whenever `inferenceVertexOAuthScopes` permits more. The hosts that get it are those listed in `sshHostAllowlist`.